**I've always understood that thinking from previous turns gets dropped, so it costs nothing later in a conversation. Still the case?**

It varies by model. Claude Haiku 4.5 strips earlier thinking blocks, which fits what you remember. Claude 4.6 and later models, such as Claude Opus 4.6 and Claude Sonnet 4.6, do the opposite: they keep earlier thinking blocks in the context and bill them as input.

This default matters when a move from extended thinking (`budget_tokens`) to adaptive thinking on the Claude API also changes the model. Claude Haiku 4.5 has only extended thinking, so going adaptive from there requires a different model. On a Claude 4.6 or later model, prior reasoning then occupies context and counts toward input charges.